**Unsourced features and unchecked models**

"An unsourced feature is an inference", according to the geometry estimate contract in Anthropic's claude-for-manufacturing plugin, so a feature that does not say where it was read from gets blocked. Lacking a comparison with a hand calculation is treated more leniently: the run degrades and states that the comparison was not made. For `quote-build`, the first rule applies to a feature missing its `source_ref` (a value such as `"drawing p1, view A, zone B3; KC-1"`), and the second applies when `model_checks` is null.